Priya's failure log looks too short. She watched Claude send a tool call with malformed arguments and later saw another call refused for lack of permission, yet her Claude Code `PostToolUseFailure` hook recorded neither.

The hook is behaving as designed. `PostToolUseFailure` covers tools that started executing and then failed. It stays silent for calls rejected beforehand: an unknown tool name, input that fails schema validation or tool-specific validation, and permission denials.

The two calls that Priya saw took different paths. The malformed one was a validation rejection, which comes back as a `tool_use_error` result before any hook runs, so neither `PreToolUse` nor `PostToolUseFailure` fires. The refused one fired `PreToolUse` but not `PostToolUseFailure`. To log denials made by the auto mode classifier, she can use the separate `PermissionDenied` event, which does not run when she denies a permission dialog herself.